Nobody watches text appear live in a nightly job that drafts appliance repair manuals; it only needs the finished document. The developer knows long outputs should stream, but dreads writing code to stitch event fragments together.

The Anthropic SDK can do the stitching. It consumes the stream and returns the complete `Message` object, identical to what a non-streaming call returns. In Python, call `get_final_message()` on the stream:

```python
client = anthropic.Anthropic()

with client.messages.stream(
    max_tokens=128000,
    messages=[{"role": "user", "content": "Write a repair manual for a dishwasher..."}],
    model="claude-sonnet-5",
) as stream:
    message = stream.get_final_message()

print(next(block.text for block in message.content if block.type == "text"))
```

This fits requests with a large `max_tokens`, such as 128000, when events don't need to be processed one by one. Existing code that reads `message.content` works unchanged.